A platform engineer wants the extensions that developers use in Claude Code to come from one centrally deployed file. She also wants to know what that still leaves open.

Claude Code's HIPAA settings example (`settings-hipaa.json` in anthropics/claude-code, deployed as `managed-settings.json`) makes hooks, MCP servers, permission rules, plugins, skills and agents come from managed settings. Nine keys do this: `allowManagedHooksOnly`, `allowedHttpHookUrls`, `allowManagedMcpServersOnly`, `allowedMcpServers`, `deniedMcpServers`, `allowManagedPermissionRulesOnly`, `strictKnownMarketplaces`, `strictPluginOnlyCustomization` and `disableSideloadFlags`.

The lock is not total. Bundled skills and built-in agents still load, as do hooks from plugins that managed settings force-enable. CLAUDE.md files and output styles aren't locked. To let reviewed items in, she adds MCP servers, plugin marketplaces and HTTP hook URLs to `allowedMcpServers`, `strictKnownMarketplaces` and `allowedHttpHookUrls`, which all ship empty.